**Code review: a Python summarizer for Safety Case Transcripts**

The function under review feeds a dashboard for a team on Enterprise Frontier Safeguards (beta). It reads a Transcript, the JSON copy of one message in a Safety Case that Anthropic asked the team to investigate.

```python
def summarize(t):
    return {
        "user": t["request"]["metadata"]["user_id"],
        "workspace": t["workspace_uuid"].removeprefix("wrkspc_"),
        "prompt": t["request"]["messages"],
        "fields": list(t["response"]),
    }
```

**`workspace_uuid`.** This field is the workspace's UUID and not its `wrkspc_` ID, so there is no prefix to strip. The call also fails when the message names no workspace, because the value is then `null`.

**`response`.** It follows the Messages API format, like `request`, but it can be `null`. Guard the access.

**Claude Managed Agents.** For a message from a Managed Agents session, `request.model` is `claude-managed-agents` and `response` is `null`. The `user_id` is the session's `sesn_...` ID, so labeling it as a user is wrong. The `request.messages` value is placeholder text with wording that can change, and it shouldn't be parsed.

**Missing context.** Keep `id`, `request_time`, `organization_uuid`, `source`, and `schema_version`.

```python
def summarize(t):
    keys = ("id", "request_time", "organization_uuid",
            "workspace_uuid", "source", "schema_version")
    out = {k: t[k] for k in keys}
    req = t["request"]
    uid = (req.get("metadata") or {}).get("user_id")
    if req["model"] == "claude-managed-agents":
        out["session_id"] = uid
    else:
        out.update(user=uid, prompt=req["messages"], response=t["response"])
    return out
```

**Labeling.** The dashboard shouldn't present the result as the original call. Anthropic removes thinking blocks and redacts MCP server tokens, and an image or document can be a placeholder.